New functionality in the Claude API is sometimes opened to developers ahead of general release, so that it can be tested and feedback can come in early. Functionality at this stage is called a beta feature. The word also appears in the Anthropic TypeScript SDK (`@anthropic-ai/sdk`), where calls such as `client.beta.messages.create()` and the `betas` request field are the means of using beta features on messages.